Sofia works in VS Code most of the day and in a JetBrains IDE for one legacy service. She has searched both extensions, and the Claude Code terminal CLI, for the place where Claude coordinates her parallel tasks, and found nothing.

The feature she wants is Projects in Claude Code, in public beta on Pro, Max, Ultra, Team, and Enterprise plans. With a Claude account, projects are available at claude.ai/code, in the desktop app, and in the Claude mobile app. They aren't available in the terminal CLI, the VS Code extension, or the JetBrains plugin. Sofia should look for the **Projects** item in the sidebar at claude.ai/code or in the desktop app's Code tab, and check the **More** menu or the tabs in **Your library** if it isn't there. Enterprise Standard and Chat seats use the sidebar at claude.ai instead.